The `description` field of a custom tool in Claude Managed Agents (beta) is required and must be non-empty. This holds for MCP server tools wrapped as custom tools for a self-hosted sandbox worker. In Python, a declaration can fall back to the tool's name, where `tool` is an MCP `types.Tool`:

```python
{
    "type": "custom",
    "name": tool.name,
    "description": tool.description or tool.name,
    "input_schema": cast(Any, tool.inputSchema),
}
```